How much reasoning has to go when a request is refused? A developer of a car-rental booking agent on Claude Haiku 5.5 asks this after the Claude API returns a 400 rejecting one earlier reasoning block.

The 400 comes from preserved thinking, which checks each `thinking` block against the conversation that produced it. The recovery is strip-and-retry, and its extent depends on the history:

- Normally, remove the rejected block and all thinking after it. This trailing run leaves the earlier blocks as one unbroken window, which the check accepts.
- If the history holds any `role: "system"` message, or two messages in a row with the same role, remove every thinking block.

This agent appends `role: "system"` reminders mid-conversation, so the second rule applies to it. After the retry, it also saves the fact of the strip, so later requests send the same stripped history.